**Why do my skills have an `anthropic-skills:` prefix in cloud sessions?**

*My claude.ai skills show up in Claude Code cloud sessions with longer names now. Must I retype every reference with the prefix?*

Usually not. Claude Code 2.1.269 (September 11, 2026) changed skills synced from claude.ai in cloud sessions to be named `anthropic-skills:<name>`, which matches the naming in Claude Desktop. The bare name still works, on the condition that nothing else uses it. A synced skill called `weekly-report`, for example, becomes `anthropic-skills:weekly-report`, and plain `weekly-report` keeps working while that name is otherwise unclaimed. When something else does use the same name, refer to the synced skill by its full prefixed form.